# Which account **Connect Claude account** uses in Claude Tag

**Connect Claude account** is the Claude Tag flow that links a person's Claude account from Slack. It takes whichever Claude account the browser is already signed in to, and that may not be the one the person intended. When the browser's account belongs to a Claude organization other than the one paired with the Slack workspace, Claude refuses the connection and sends the DM "This workspace is connected to a different Claude organization."